**Arguments of `WorkloadIdentityCredentials` in an Okta setup (Python)**

`WorkloadIdentityCredentials`, imported from the `anthropic` Python package, is passed to the client's `credentials` parameter to use Workload Identity Federation. For Okta it takes a function that returns the Okta access token string, plus the IDs of the federation rule, organization, service account and workspace. Below, `fetch_okta_token` is that function, defined by the developer and passed without being called.

```python
import os
import anthropic
from anthropic import WorkloadIdentityCredentials

client = anthropic.Anthropic(
    credentials=WorkloadIdentityCredentials(
        identity_token_provider=fetch_okta_token,
        federation_rule_id=os.environ["ANTHROPIC_FEDERATION_RULE_ID"],
        organization_id=os.environ["ANTHROPIC_ORGANIZATION_ID"],
        service_account_id=os.environ["ANTHROPIC_SERVICE_ACCOUNT_ID"],
        workspace_id=os.environ.get("ANTHROPIC_WORKSPACE_ID"),
    ),
)
```

Requests on this client use `client.messages.create(...)` as usual.